# Briefing: why a well-formed Claude Opus 5.6 request can still be refused

A Messages API request can have a valid body and still fail on Claude Opus 5.6, because one requirement concerns the caller's data retention. Claude Opus 5.6 is a Covered Model, which the models teams migrate from (such as Claude Opus 5.5, Claude Opus 5 or Claude Sonnet 5.6) are not. It needs 30-day data retention unless the organization is eligible for zero data retention (ZDR) with it.

Two groups are clear already. Organizations on standard data retention have no retention change to make. Organizations with Enterprise Frontier Safeguards ZDR can call Claude Opus 5.6 under that arrangement. Other ZDR arrangements, called Legacy ZDR, need an eligibility check.

The requirement also holds on cloud platforms, where retention might have to be turned on. The details vary:

| Platform | What to expect |
| --- | --- |
| Claude API | A request that misses the requirement gets a 400 error. |
| Claude Models on Google Cloud (Google managed) | Requests get a 403 error until data sharing is turned on. Projects approved to use the model with ZDR are exempt. |
| Amazon Bedrock | Retention that the account enabled for another model can also apply to Claude Opus 5.6. Read the Bedrock retention rules first, including who can use the model in AWS GovCloud (US). |

An alert that watches only for 400 responses would catch the retention failure on the Claude API and miss it on the Google managed platform, where the status is 403.